**Q: I did an Anthropic Interviewer session back in December 2025 and another one more recently. I assume one privacy article explains both?**

That assumption can send you to the wrong page. For Anthropic Interviewer, the research survey tool on Claude Free, Pro and Max, the Anthropic Privacy Center splits its explanation by the date on which a session was completed. One article describes how responses are collected and used for sessions completed on or after March 23, 2026. A different article covers sessions completed in December 2025. Read the December 2025 article for your first interview. If you finished the second one on March 23, 2026 or any later day, the newer article applies to that session.